`fileID` is the key that the Anthropic PHP SDK uses to point a message at a file uploaded through the Claude Files API. It sits inside the `source` of a `document` content block, next to `'type' => 'file'`, and holds the `id` of the object that `$client->files->upload()` returned, here `$file`. A text block in the same user turn carries the instruction. This form needs SDK 0.43.0 or later and no beta header.

```php
$message = $client->messages->create(
    model: 'claude-opus-5-6',
    maxTokens: 1024,
    messages: [['role' => 'user', 'content' => [
        ['type' => 'document', 'source' => ['type' => 'file', 'fileID' => $file->id]],
        ['type' => 'text', 'text' => 'Summarize this document.'],
    ]]],
);
```